A freelance developer is about to try building agents from Terraform code and wonders which login details to prepare first. For the Claude Managed Agents examples in the Anthropic Terraform provider's repository (anthropics/terraform-provider-anthropic), the answer is an API key or a profile for the target workspace, meaning the workspace where the example creates its resources. That rule covers `quickstart`, `scheduled-deployment`, `coding-agent`, `multi-agent-team` and `multiple-identities`, all under `examples/managed-agents/`.

One example is an exception. `bedrock` creates an agent, a memory store and a memory on Amazon Bedrock, and it needs AWS credentials.

The Organization examples in the same repository have different requirements: they call for an `org:admin` profile, and the organization `quickstart` also accepts an Admin API key. Since this developer plans to start with the Managed Agents `quickstart`, a workspace API key or profile is what he sets up.